# Design note: a skill inventory for Google Cloud and Microsoft Foundry

**Goal.** Our team reaches Claude through Google Cloud (Anthropic managed) and through Microsoft Foundry. We want a report of the skills that users created, gathered with the List Skills endpoint (`GET /v1/skills`) on each platform.

**Google Cloud adapter.** The project and the workspace ID are part of the URL path, ahead of `/invoke/v1/skills`. The bearer token comes from gcloud.

```bash
curl https://claude.googleapis.com/v1/projects/$ANTHROPIC_GOOGLE_CLOUD_PROJECT/locations/global/workspaces/$ANTHROPIC_GOOGLE_CLOUD_WORKSPACE_ID/invoke/v1/skills \
    -H 'anthropic-version: 2026-10-21' \
    -H "Authorization: Bearer $(gcloud auth application-default print-access-token)"
```

**Microsoft Foundry adapter.** The resource name is part of the hostname, the path starts with `/anthropic`, and the key travels in an `api-key` header rather than `Authorization`.

```bash
curl https://$ANTHROPIC_FOUNDRY_RESOURCE.services.ai.azure.com/anthropic/v1/skills \
    -H 'anthropic-version: 2026-10-21' \
    -H "api-key: $ANTHROPIC_FOUNDRY_API_KEY"
```

**Filtering.** The endpoint's optional `source` string parameter accepts `"custom"` for user-created skills only and `"anthropic"` for Anthropic-created skills only. The report concerns user-created skills, so both adapters append `?source=custom` to their URLs.

**Columns.** We map the report to the fields seen on a Skill object in the endpoint's example 200 response:

- `id`, a value such as `skill_01JAbcdefghijklmnopqrstuvw`, identifies each row.
- `display_name` and `latest_version_id` are shown as they arrive.
- `created_at` and `updated_at` are timestamps such as `2024-10-30T23:58:27.427722Z`.
- `source` is an object, for example `{"type": "custom"}`, so the column reads `source.type`.
- `type` holds `"skill"` in the example, and we leave it out of the report.